A travel-planning agent accounts for most of a small company's Claude API bill. The founder asks for a single figure: how much would they save by making Claude work less hard on each request, or by switching to a cheaper model?

Effort and model choice are tradeoff levers, which exchange cost for intelligence. To size their savings ceiling (the most they could save), the developer takes Anthropic's published tradeoff curves from the Cost Optimization page and applies them to the biggest spend concentrations, here the planning agent. The answer goes to the founder as a range. A single figure would mislead, because the quality cost is unknown until an eval, a test of output quality on the project's own tasks, has run. If that page could not be fetched, the developer would report only a relative bucket such as largest, medium or small.